# Troubleshooting the Claude Code Rewind Menu

The rewind menu opens with `/rewind` and lists the prompts you sent in a Claude Code session. Checkpoints are the restore points behind it.

## A message is marked "No code restore"

**Cause:** You typed that message while Claude was still working. Such a message can carry the **No code restore** label, which means it has no checkpoint of its own.

**Fix:** Select the earlier prompt that started the turn, then choose **Restore code** or **Restore code and conversation**. Expect a wider rollback than you may want: Claude's file edits from the entire turn are reverted, including those it made before your message arrived.

## The restore reports skipped files

**Symptom:**

```
Restored the code, but skipped N files
```

**One cause:** When you choose **Restore code** or **Restore code and conversation**, Claude Code passes over any tracked path that is a symlink or a hard link. Other skip reasons also exist.

**Effect:** The skipped files keep whatever they contain now.

**Fix:** Ask Claude to reverse its edit to the linked file, or change the file yourself.

## A prompt lists file changes although Claude only ran a shell command

**Cause:** This is expected. The count under each prompt covers changes to files Claude had already edited with its file editing tools, whatever caused those changes. A shell command that modifies one of those files therefore shows up as a file change under its prompt.